Server-managed settings are a Claude Code feature for Claude for Teams and Claude for Enterprise customers. They let an organization's Owners define one central configuration that Anthropic's servers deliver to Claude Code, so no device management infrastructure is needed. Each Claude Code client fetches the settings automatically when two conditions hold: the user authenticates with an eligible credential, and the platform supports server-managed delivery.